An e-commerce developer for a shoe retailer maintains the product data that feeds the store's Facebook and Instagram ads. Marketing plans to start testing automatically assembled ad variations next week, and he wants to know the underlying data is sound first.

The `meta-ads-catalog-ads` skill handles that check. It belongs to Meta Ads Skills - Automations.app, a Claude marketplace plugin made by Automations.app. The skill reviews three aspects of Meta catalog ads, which are ads drawn from a product catalog: feed health, item-set eligibility, and product ID joins, the matching of records by product identifier. The review is meant to come before dynamic creative tests. That order suits his situation, since he can run it now and hand marketing a reviewed feed, item sets and ID joins ahead of their test.